The `CMakeLists.txt` of the Zoom plugin's Video SDK Linux example (anthropics/knowledge-work-plugins) fixes the project's folder layout. It compiles `src/main.cpp` and `src/BotDelegate.cpp`, takes headers from `include` and `include/zoom_video_sdk`, and links from `lib/zoom_video_sdk`. Both RPATH properties point to that same library folder, and the executable is written to `bin`.

```cmake
set_target_properties(${PROJECT_NAME} PROPERTIES
    BUILD_RPATH "${CMAKE_SOURCE_DIR}/lib/zoom_video_sdk"
    INSTALL_RPATH "${CMAKE_SOURCE_DIR}/lib/zoom_video_sdk"
    RUNTIME_OUTPUT_DIRECTORY ${CMAKE_SOURCE_DIR}/bin
)
```